A developer at a travel agency set out to make a separate Azure key for a Claude itinerary planner. She typed a name the team had used before. No second key appeared in the vault, and an old key now shows an extra version.

Azure Key Vault treats a reused name this way: `az keyvault key create` adds a new version to the existing key. When creating a key for Claude's customer-managed encryption keys (CMEK), pick a name that no other key in the vault uses. Here the unused name is `itinerary-claude-cmek`, and the AES type requires a Premium vault:

```bash
az keyvault key create \
  --vault-name <your-vault-name> \
  --name itinerary-claude-cmek \
  --kty oct-HSM --size 256 \
  --ops wrapKey unwrapKey \
  --tags anthropic-org-<ORGANIZATION_UUID>=true
```

`<ORGANIZATION_UUID>` stands for the Anthropic organization ID in lowercase, without the `org_` prefix.